**Can I control how much Claude Code does without asking me? Sometimes I want it hands-off, and sometimes I don't want it touching anything.**

Yes, through permission modes. Press Shift+Tab to cycle through them:

- `auto` approves actions automatically, with a background safety check. It is available on supported models, unless your organization has turned it off in managed settings.
- `manual` asks before risky edits or commands.
- `acceptEdits` lets file edits go through but still asks before running commands.
- `plan` is read-only. Claude Code proposes a plan and waits for your approval.

For hands-off work, use `auto` where it's available. When nothing should change yet, switch to `plan`.